**Caching, model selection, token counting: a cost checklist**

Cost optimization on the Claude API rests on three strategies. The first is prompt caching, applied to context that is sent repeatedly; in the Python SDK it can be turned on with `cache_control={"type": "ephemeral"}`. The second is selecting a model that fits the task: `claude-opus-5-6` for most work, `claude-sonnet-5-6` for high-volume production, and `claude-haiku-5-5` only for simple, speed-critical jobs. The third is calling `client.messages.count_tokens(...)` ahead of a request in order to estimate what it will cost.